**Q: We're split across AWS and Google Cloud. Can both sides use Claude Managed Agents, and will defining an agent be identical everywhere?**

Both sides have access, in beta. Claude Managed Agents is listed with beta status on four platforms:

- Claude API
- Amazon Bedrock
- Claude Platform on AWS
- Claude Models on Google Cloud (Anthropic managed)

The beta header is `managed-agents-2026-04-01`. Identical setup is not something to assume: on Amazon Bedrock, some of how you define an agent (the reusable, versioned configuration of model, system prompt, tools, MCP servers and skills) works differently. Amazon Bedrock and Claude Platform on AWS are separate entries in that list, so confirm which one your AWS team uses.